How much could this fix possibly gain? In eval hill-climbing of a Claude-powered app, the answer is the score that the affected cases are losing now, and nothing beyond it. A behavior that shows up in only a few train cases and costs little on each has a low ceiling, however well it is fixed. For that reason the analyzer subagent, which proposes each round's change, is told to size the opportunity first by stating the case count and the total cost on the target metric.